To classify and summarize thousands of app-store reviews cheaply, a developer plans to pick a smaller model and turn its thinking up. Claude Fable 5.1 never made the candidate list because it seemed like too much model for the job.

It belongs in the comparison at `low` effort, the lowest level of the setting that balances intelligence, latency and cost. At `low`, Claude Fable 5.1 is often competitive with Claude Opus and Claude Sonnet models on cost per task while scoring higher. Test it wherever a smaller model at higher effort is being considered.

One behavior needs watching. At `low`, Claude Fable 5.1 calls search and retrieval tools less often and may answer from memory. If the review pipeline relies on looking up current release notes, include cases in the evals that check whether the lookup happens.